**Q: I assumed `k12-lesson-differentiation` pastes the full standard text wherever a standard comes up, so teachers don't have to look it up. True?**

No. The output contract of Anthropic's `k12-lesson-differentiation` skill tells Claude to quote the academic standard verbatim exactly once. Every other mention, including prerequisite grounding and forward connections, uses the standard's code plus a gist of ten words or fewer. The contract says never to re-paste full standard text. This belongs to the skill's density rules, a set of hard requirements written because teachers consistently flag dense walls of text in their documents.